**Q: My dashboard groups Claude API spans by `anthropic.message.stop_reason`, and the OpenAI-compatible calls all come up blank. Bug?**

No, that attribute isn't on those spans. For requests to the OpenAI-compatible endpoint, `POST /v1/chat/completions`, the Claude API emits an `anthropic.chat.completions.create` OpenTelemetry span that carries `gen_ai.response.finish_reasons` instead. It is a `string[]` holding the response's `finish_reason`, for example `["stop"]`. It replaces both `anthropic.message.stop_reason` and the refusal category attribute `anthropic.message.stop_details.category`, so group those calls by `gen_ai.response.finish_reasons`. To match a span to a specific response, use `anthropic.request.id`, which on this span holds the value of the `x-request-id` response header.